The deprecated Archive Tunnel Certificate endpoint of the Claude Admin API, which archives an MCP tunnel's certificate, still serves existing integrations during its migration window. Those integrations continue to work with the `org:manage_tunnels` scope and this beta header:

```
anthropic-beta: mcp-tunnels-2026-05-19
```

The arrangement lasts only for the migration window, after which the endpoint will be removed. Its replacement, `/v1/tunnels` on the Claude API, uses the `mcp-tunnels-2026-06-22` header value and a WIF token with the `workspace:manage_tunnels` scope.